**Which HTTP verb changes an organization resource in the Anthropic TypeScript SDK**

A POST to a path such as `/v1/organizations/users/{user_id}` or `/v1/organizations/ip_allowlist` is how an existing organization resource gets modified; PUT and PATCH are not used for it. The pattern holds under `/v1/organizations/` for Google project data controls, the IP allowlist, compliance settings, users, workspaces, and a workspace's rate limits, members and service accounts. In the Anthropic TypeScript SDK, the beta method behind each of these POST requests is called `update`, on the matching resource under `client.beta.organization`.

```ts
// POST /v1/organizations/users/{user_id}
client.beta.organization.users.update(userID, { ...params })
// POST /v1/organizations/ip_allowlist
client.beta.organization.ipAllowlist.update({ ...params })
```